Claude Code offers its highest leverage on work that engineers tend to avoid, such as legacy files, unfamiliar services, or test scaffolding. For code a person writes routinely, the objection "I am faster without it" is likely true, and the Claude Code champion kit says to grant that. The suggested evidence is to time one tedious task both ways, with and without Claude Code, and compare the results.